**Canceled or refused? An MCP App can't tell**

A user who cancels a download produces the same result as a request that Claude refuses. So does a **Download file** dialog that Claude closes, and so does a download that Claude couldn't start. An MCP App, the interactive UI of an MCP server, has no way to separate these four from the result, so its message should avoid naming a cause. During debugging, a missing dialog is the signal to compare the file's extension against Claude's refused types: programs, installers, shortcuts, and some script types. All four failures surface as `isError: true` from `app.downloadFile`.